# Decision Guide: Which Classic Zoom Scope Covers Data from a Finished Meeting?

This guide follows the classic OAuth scopes reference in the Zoom plugin for Claude (`partner-built/zoom-plugin` in `anthropics/knowledge-work-plugins`), which takes its content from Zoom's developer docs. A scope is a named permission, and the reference lists the APIs associated with each one.

**Does the app need participants, poll results or Q&A?** Those calls sit under the meeting read scopes. Get past meeting details, Get past meeting participants, List past meeting instances, List past meeting's poll results and List past meetings' Q&A are all associated with `meeting:read` and with `meeting:read:admin`.

**Whose meetings are involved?** Since the two read scopes list identical APIs, the description decides the choice. `meeting:read` is "View your meetings". `meeting:read:admin` is "View all user meetings".

**Is the goal to fetch one summary?** Summaries have a scope family of their own. `meeting_summary:read`, described as "View your meeting summaries", has a single associated API: Get a meeting or webinar summary.

**Must the app list the summaries in an account?** `meeting_summary:read` does not include that call. `meeting_summary:read:admin`, described as "View all user meeting summaries", adds List an account's meeting or webinar summaries to the Get call. The summary read scopes therefore differ in their API lists, unlike the meeting read scopes.

**Will the app delete a summary?** Of the three `meeting_summary` scopes listed, only `meeting_summary:master` includes Delete a meeting or webinar summary. Its description is "View and manage sub account's user meeting summaries", and it covers getting and listing summaries as well as deleting them.